A list of accepted event types inside a `400` error message tells you that the request named a type outside that list. A misspelling such as `external_key.fail` in place of `external_key.failed` is worth checking for. Compare the names in the message with what you sent in `enabled_events`, the field that selects events for an organization webhook endpoint. Organization webhooks are in beta on the Claude API and use the header `anthropic-beta: webhooks-2026-10-07`.